How a request finds a self-hosted Claude Managed Agents server depends on the tool that sends it. Raw HTTP, as with cURL, carries the address in its URL, so Anthropic's `https://api.anthropic.com` must be swapped out by hand. Code using the official SDK, and commands using the `ant` CLI, need no URL edit, because they take the address from an environment variable. One name covers both cases: export `ANTHROPIC_BASE_URL` for the SDK and CLI, and write `$ANTHROPIC_BASE_URL` at the start of raw URLs.